# Questions about content blocks in a Python tool calling loop for Claude

These answers describe the traditional tool calling loop, where the application runs each tool and sends back the result, in the Claude Cookbook's programmatic tool calling tutorial (November 24, 2025). It is written with the Anthropic Python SDK.

**Does the traditional loop use a beta?** Yes. Even this baseline calls `client.beta.messages.create` with `betas=["advanced-tool-use-2025-11-20"]`.

**Where do the block classes come from?** The non-beta classes live in `anthropic.types` and the beta ones in `anthropic.types.beta`. The loop's `isinstance` checks accept either variant.

```python
from anthropic.types import TextBlock, ToolUseBlock
from anthropic.types.beta import BetaMessageParam as MessageParam
from anthropic.types.beta import BetaTextBlock, BetaToolUseBlock
```

**Why check types when the stop reason is already `tool_use`?** Such a response can mix text with tool calls. In the tutorial's run, the first reply from `claude-sonnet-4-6` had a brief explanation followed by a `get_team_members` call with `{"department": "engineering"}` as input, a `toolu_` ID, and "model (direct)" shown as the caller.

**How does a block become a function call?** The loop selects the tool use blocks and reads `name`, `input` and `id`. It looks the name up in `tool_functions`, a dict from tool names to Python functions.

```python
for block in response.content:
    if isinstance(block, (BetaToolUseBlock, ToolUseBlock)):
        tool_name = block.name
        tool_input = block.input
        tool_use_id = block.id
        result = tool_functions[tool_name](**tool_input)
```

**Which block holds the final answer?** Once `response.stop_reason` equals `"end_turn"`, the loop stops and takes the first text block, with `None` as the default.

```python
final_response = next(
    (block.text for block in response.content
     if isinstance(block, (BetaTextBlock, TextBlock))),
    None,
)
```